Agentic finance, global macro, corporate actions and equity research are the four areas that one vendor in the Claude marketplace says it covers through a single unified integration. The vendor presents itself as both a marketplace for financial data and fintech infrastructure for AI workflows, and it claims to be the leading one. This vendor is viaNexus, listed for Claude as viaNexus vAST.